Priya runs a small data-analytics company and has built a Model Context Protocol (MCP) server that returns sales figures as plain text. She wants users to see an interactive chart instead, and she wants it to behave the same in several independent MCP hosts, the applications that connect to MCP servers. Her team had started sketching its own ad hoc format for each host.

There is an official route: MCP Apps, the extension for interactive user interfaces over MCP. The MCP Apps Working Group defines it, evolves it and maintains it. That group oversees the extension specification, the SDK, the reference implementations, the security model, conformance work and guidance, all so that apps run safely and consistently across independent hosts. Priya's team should build on that extension and follow the group's specification instead of inventing a format per host.